A junior developer on a customer support team logs her first Zoom stream notification and sees several fields that she cannot tell apart. The Zoom plugin's RTMS webhooks reference, in Anthropic's knowledge-work-plugins repository, defines four of the payload fields.

`rtms_stream_id` is the unique identifier of the stream. `server_urls` holds the URL of the WebSocket signaling server, for example `wss://rtms-sjc1.zoom.us/...`. `meeting_uuid` is the meeting's unique identifier, and it is needed for the signature. `signature` is an auth signature that arrives already computed.

The last two fields give her a choice about authentication. She can generate the signature herself, which for a meeting requires `meeting_uuid`, or she can use the pre-computed `signature` value, which the reference describes as an alternative to self-generating one.